"Invalid access token" and "does not contain scopes" are Zoom REST API errors that the Zoom plugin's rest-api skill, in Anthropic's knowledge-work-plugins repository, groups together. The skill names four common causes to cover: the OAuth app type is wrong for the use case, the token comes from the wrong account or app, the scopes were not granted or not activated, or `me` is used incorrectly, since User OAuth and Server-to-Server (S2S) OAuth have their own rules for it.